# Worked example: a two-cause outage on a Terraform-built EFS bucket

A team on Claude Platform uses Enterprise Frontier Safeguards (EFS, in beta) with customer-owned storage, so Anthropic writes its workspace's Sealed Safety Data to an Amazon S3 bucket that the team created with Terraform.

**Monday 09:00.** An account cleanup removes the bucket's IAM roles, and an AWS organization policy is tightened in the same change. Anthropic can no longer write.

**10:15.** An engineer sees that new objects have stopped. Writes have been failing for more than about an hour, so she tells the Anthropic account team immediately and starts the repair.

**10:30.** The deleted roles had fixed names, including `anthropic-efs-ingest`. A colleague proposes switching to a different setup file. She declines, because fixed-name roles call for restoring the same setup, with the deployed file as the reference.

**10:45.** She opens the folder used for the original deployment, copies the apply command from the header of the bucket's Terraform file, and runs it with the same region and values. Had the folder been lost, the step would have been to contact the account team at once.

**11:10.** Writes still fail, because the new organization policy keeps Anthropic out. She adds Anthropic's AWS account to the policy.

**11:30.** Objects arrive again, and she sends the account team a second message saying the bucket works.

The incident remains open, since Anthropic must now run a recovery that may not succeed. Data sent at 09:00 Monday and still unrecovered would be deleted about 72 hours after sending, around 09:00 Thursday. On Claude Platform on AWS that time can be shorter.